Answers in an MCP server evaluation are checked by direct string comparison, and an LLM may return a list in a different order or format. Lists of values, IDs or strings, complex objects and natural language text are therefore excluded as answers, unless three things hold: string comparison can straightforwardly verify the answer, the answer can realistically be reproduced, and an LLM is unlikely to order or format it differently. Anthropic's mcp-builder skill states this restriction in its evaluation guide, kept in the anthropics/skills repository.